Swapping old turns for a summary, or appending the summary response and carrying on, both fail on a Claude message thread. The first conflicts with the thread being append-only; the second fails because the API never stores the response holding the `compaction` block. The supported route under threshold compaction (beta `compact-2026-01-12`) is a new thread begun from that summary. If you use async tools, check for calls still running first, since their later results can't be accepted by the new thread.